Pausing to confirm a plan, asking a question it could answer itself, or halting after one part of a multipart task: Claude Sonnet 5.5 sometimes does these on agentic coding tasks at `low` and `medium` effort. The first remedy is a higher effort level. The second is a system prompt telling the model to continue until all requested work is finished, asking only when blocked without the user or ahead of a risky step, then to stop and report with no unrequested additions. Expect longer, costlier sessions. Retain your existing rules on risky or irreversible actions, which that instruction doesn't replace.